Before a board meeting, a chief operating officer is asked what numbers another company has actually reported after rolling an AI assistant out to its whole staff. Anthropic's case study on Zapier's use of Claude Enterprise gives three headline figures he can cite as Zapier's results. First, 89% of all Zapier employees had adopted AI, the highest rate in the company's history. Second, Zapier had deployed more than 800 AI agents internally, a number larger than its employee count. Third, usage of the Anthropic app grew 10x year over year. He should present these as the key results reported in that case study, measured at Zapier, a fully remote automation company.